`quora-ads-bidding-pacing` is a skill in the Quora Ads Optimizer plugin that Automations.app lists in the Claude marketplace. It diagnoses three things in Quora Ads: bids, targets and pacing. The skill works under a stated limit, which is that the recommendations it makes stay within the approved budget.